`assessing-release-readiness` belongs to Quality Supervisor, the Qase plugin listed in the Claude marketplace. It produces an evidence-backed go / no-go assessment for a Qase release scope. That scope can be a milestone, a test plan or a set of runs. The listing says to use it when the user asks whether they are ready to ship, release or cut a version.